# Test plan: a client for Claude Enterprise plugin lookups

These cases cover a client that calls `GET /v1/organizations/plugins/{plugin_id}` in the Plugins API. The API requires an Enterprise Admin API key, and it is unavailable to Claude Console organizations and to organizations with HIPAA readiness enabled.

**Case 1: malformed ID.** Pass a value without the `plugin_` prefix, such as a `pluginver_` or `marketplace_` ID sent by mistake. Expect `400`.

**Case 2: unknown ID.** Pass a `plugin_`-prefixed ID that is not in the organization's inventory. Expect `404`. The client should report this differently from case 1.

**Case 3: ID fields.** On success, assert that `id` starts with `plugin_`, `marketplace_id` with `marketplace_`, and both `served_version_id` and `latest_version_id` with `pluginver_`. Include fixtures with `served_version_pinned` as `false` (not yet pinned) and `true` (pinned).

**Case 4: duplicate names.** Load two plugins with the same `name` and different `marketplace_id` values. Both must survive, since names are unique within a marketplace and not across the organization.

**Case 5: rename.** Return the same `id` with a new `name` for a member-owned plugin, which happens when a member renames it in claude.ai. The client must update the existing record. An organization-owned plugin's name is fixed.

**Case 6: creators.** Parse each `created_by` fixture:

```json
[
  {"type": "user_actor", "user_id": "user_...", "email_address": "..."},
  {"type": "user_actor", "user_id": "user_...", "email_address": null},
  {"type": "api_actor", "api_key_id": "apikey_..."},
  null
]
```

A `user_actor` is a person in claude.ai, and an `api_actor` is an API key. `null` means no creator is recorded, as with plugins synchronized from Git. Add one fixture with an unrecognized `type`, because other actor types might appear.